**I'd like to prefill the signup form after someone signs in with Claude. What do I ask for to get their address and full name?**

Request `openid email profile` as the `scope` of your authorization request. In signing in with Claude, a Beta Service, those scopes decide which personal claims the ID token carries. The `email` scope is required for `email`, the address on the person's Claude account, and for `email_verified`, which is either `true` or absent. The `profile` scope is required for `name`, the account's full name. Both scopes need `openid`. Leave the name box editable and ready to be empty: even with `profile`, the `name` claim appears only when the account has a name.